**Q: Nobody can log in to Claude Code since we changed the org restriction in managed settings. I figured a bad value would just be ignored?**

For this key it isn't ignored. If `forceLoginOrgUUID` is present in your managed settings but invalid, Claude Code permits no organization to log in until the value is fixed. Correct it in the managed source that sets the key.

Another organization key has its own fallback: an invalid `allowedAdminConsoleOrgUUIDs` is treated as an empty list until you repair it. To find what Claude Code rejected, run `claude doctor` on an affected machine, which lists each invalid entry together with its source and field.